The material-contract-schedule skill, part of the corporate-legal plugin in Anthropic's claude-for-legal repository, exists to populate a schedule that a purchase agreement refers to. The agreement contains a representation (a "rep") that reads "Schedule 3.X lists all Material Contracts." Working from diligence findings, the skill builds that schedule, showing which contracts are material under the agreement's own definition and presenting them in the format the agreement requires.